Resolving a runtime error with the Dart and Flutter plugin for Claude follows four steps: fetch an active stack trace, locate the line that fails, apply a fix, and verify the resolution. The work relies on `get_runtime_errors` and `lsp`, with `hot_reload` used for the verification at the end. The skill that carries out this sequence is `dart-fix-runtime-errors`.